**In Anthropic's risk assessment example, the agent updates the risk rating on its own and cuts the analyst out, correct?**

No, the analyst keeps the final decision. Anthropic's "Building AI agents for financial services" contrasts two workflows. In the manual one, an analyst pulls data from five different systems, reviews it and updates a risk assessment. In the agent version, the agent monitors transaction patterns across those systems, recognizes concerning trends, drafts updated risk recommendations based on current regulations, and routes them to the right analyst for approval. What moves to the agent is the coordination and analysis. The recommendations are drafts until a human analyst decides on them.